**PDF preparation best practices**

The best practices for PDF support in the Claude API include four that concern the file itself. Use standard fonts. Check that the text is clear and legible. Rotate pages to their proper upright orientation. Split large PDFs into chunks when needed. Splitting matters because dense documents can fill the context window, and large ones can fail, before a request reaches the page limit.